**Late January and late July 2027 in the MCP calendar**

Late January 2027 is when Model Context Protocol (MCP) maintainers start planning the specification release due in September 2027, and late July 2027 is when they start on the one due in March 2028. Contributors who want to follow priority setting for either release can watch those dates. After them, cycles run on the full recurring calendar of March and September releases. Both planning dates are set in the transition rules of SEP-3398, the process proposal accepted 2026-10-14.